An engineer building a code-review agent on Claude Opus 4.7, with a trial on Claude Opus 4.8, left the thoroughness setting blank and assumed the default was the best choice for coding.

Both models default to `high` effort, the parameter controlling token spending, while the recommended start for coding and agentic use cases is `xhigh`. That level applies only if set explicitly with `output_config={"effort": "xhigh"}` in the Python SDK, and the passed value overrides the default. For most other intelligence-sensitive workloads, `high` is the level to use, and on Claude Opus 4.7 it is the minimum for them.

On Claude Opus 4.7, `medium` serves cost-sensitive workloads, and `max` is warranted only when evals reveal measurable headroom at `xhigh`. On Claude Opus 4.8, a step down to `medium` or `low` should come only after measuring that the lower level keeps quality on those evals.